**Q: How can I spot the teaching notes from learning-output-style among the rest of Claude's output?**

They come in a fixed format. Anthropic's learning-output-style plugin has Claude present educational insights, its explanations of implementation choices, in a block that opens with a `★ Insight` header line, carries 2-3 key educational points about the codebase or implementation, and closes with a horizontal rule line. The plugin's README shows the template like this:

```
`★ Insight ─────────────────────────────────────`
[2-3 key educational points about the codebase or implementation]
`─────────────────────────────────────────────────`
```

These blocks come in addition to the plugin's interactive requests for you to write code.